No banner, no **Beta token**, and a leak to handle: this is what a Claude Enterprise organization faces on a research preview MCP tunnel's page in claude.ai when it doesn't have access to MCP tunnels. The page lists a different credential, and its controls settle the matter. Rotate-only means following the **Beta token** leak steps. A value that can be displayed means following the "This is a beta tunnel" leak steps, where archiving is permanent. That credential is labeled **Tunnel token**.